The `order`, `page`, and `limit` parameters control how the Compliance API's remote session messages endpoint, offered to Claude Enterprise organizations, delivers a transcript. Without `order`, messages arrive oldest first; `order=desc` reverses them. Paging follows the `page`/`next_page` scheme that the remote session list endpoint uses. `limit` sets the page size, defaults to 100, and has a maximum of 1,000.

```bash
curl --fail-with-body -sS -G \
  "https://api.anthropic.com/v1/compliance/apps/sessions/remote/cse_01WpQrStUvXyZaBcDeFgHjK6/messages" \
  -H "x-api-key: $ANTHROPIC_COMPLIANCE_ACCESS_KEY" \
  -H "anthropic-version: 2026-10-21" \
  --data-urlencode "order=desc" \
  --data-urlencode "limit=1000"
```